**Looking up, removing or adding a skill on Claude Platform**

Checking the details of one skill takes its `skill_id` and a `GET /v1/skills/{skill_id}` request, which the Claude Skills API names GetSkill. Swapping the method to `DELETE` on that path removes the skill (DeleteSkill). Without an ID, `GET /v1/skills` shows the list of skills (ListSkills), while `POST /v1/skills` adds a new one (CreateSkill). These requests carry an API key and an `anthropic-version` header such as `2026-10-21`; the Skills API has left beta and takes no beta header.